**How to Add LILT to Claude and Submit Content for Translation**

LILT is a Claude marketplace plugin whose listing describes it as "High-quality translation with human verification." These steps cover adding it, choosing a translation route and recognizing its tools.

**Step 1: Add the plugin.** Open the LILT listing at https://claude.com/marketplace/plugins/lilt and select "Add to Claude." The link opens in a new tab.

**Step 2: Decide which kind of translation you want.** LILT says content can be submitted for brand-aligned translation in either of two ways: through customized AI, or through human-verified translation.

**Step 3: Submit the content with a prompt.** According to LILT, a simple prompt is what it takes to send content for translation. LILT states that this ensures the highest quality and that you keep full control.

**Step 4: Know the tools the plugin provides.** A tool is a named operation that a plugin makes available in Claude. The LILT plugin has five:

- `translate_text`
- `translate_files_with_verification`
- `get_credit_balance_information`
- `check_job_status`
- `download_job`

Two of the five names begin with `translate`, and one of those, `translate_files_with_verification`, mentions verification, the feature highlighted in the plugin's tagline. Two others refer to jobs: `check_job_status` and `download_job`. The remaining tool, `get_credit_balance_information`, refers to a credit balance.